Enterprise Frontier Safeguards (EFS) program requirements include commitments on response time and sign-in security. A company responds to Anthropic's alerts within 48 hours, reports back within 7 days, and uses phishing-resistant multi-factor authentication. The Verification Portal (portal.anthropic.com) can ask the company to confirm that it will meet them before the terms of this Claude Platform beta are accepted. Questions about what a requirement covers go to the Anthropic account team or support, ahead of acceptance.